The statement named `NobodyHardDeletesSlabVersions` sits in the bucket policy of an Amazon S3 bucket used as customer-owned storage for Enterprise Frontier Safeguards (EFS, in beta). It denies the `s3:DeleteObjectVersion` action for anything under the `slab/` prefix, and the denial applies to every person and role, including the roles Anthropic uses. Other prefixes, such as `media/`, get no matching statement in the policy.